**Choosing an interface when an application needs cached prompts**

A developer who has tested Claude with an official OpenAI SDK and now wants to cache prompts has to change interfaces. Calls made that way pass through Anthropic's OpenAI SDK compatibility layer, which is intended mainly for testing and comparing model capabilities and offers no caching support. The native Claude API is where prompt caching can be used, so the requests that need it must be sent there.